A corporate paralegal scans the command list of his team's legal plugin and finds nothing to type for meeting minutes, a deal briefing, or checking what their bulk review software produced. He assumes these jobs aren't covered.

They are. The corporate-legal plugin of Anthropic's Claude for Legal has three skills that come without slash commands. The board-minutes skill drafts board or committee minutes in house format. The deal-team-summary skill aggregates diligence findings into a deal briefing. The ai-tool-handoff skill detects Luminance or Kira and runs QA on bulk-tool output.

Watching the data room is handled differently, by a scheduled agent named dataroom-watcher. It monitors uploads to the VDR (virtual data room) and posts checklist status. Whatever the skills draft goes to an attorney for review.